**An MRR of 0.865 in the Claude Cookbook RAG guide**

An average Mean Reciprocal Rank (MRR) of 0.865, compared with 0.74 for basic RAG, was the largest retrieval gain recorded in the Claude Cookbook's July 2024 Retrieval Augmented Generation (RAG) guide. The same run showed average recall of 0.6933, average precision of 0.4367 and average F1 of 0.5359. The pipeline behind these scores was Level 3, which pairs summary indexing with re-ranking by Claude. Because the run used Claude 3 Haiku for generation and Claude 3.5 Sonnet for judging, the figures are not expected to repeat exactly on current models.